**Extra usage in Claude Code**

"Extra usage" is a renamed Claude Code term, and its current name is usage credits. The command follows the new name:

```
/usage-credits
```

The phrase "extra usage" still appears in older docs, blog posts and community content about Claude Code. Wherever it does, read it as usage credits.